**How do I lay out a Claude moderation prompt that has category definitions and asks for output my code can parse?**

Anthropic's Python example puts user content in `<message>` tags and definitions in `<categories>` tags, adds a reminder to remember them all, and asks for bare JSON with no markdown or code fences. Here `unsafe_category_str` holds one "category: definition" entry per category:

```python
assessment_prompt = f"""Determine whether the following message warrants moderation, based on the unsafe categories outlined below.

Message:
<message>{message}</message>

Unsafe Categories and Their Definitions:
<categories>
{unsafe_category_str}
</categories>

It's important that you remember all unsafe categories and their definitions.

Respond with ONLY a JSON object, using the format below:
{{
  "violation": <Boolean field denoting whether the message should be moderated>,
  "categories": [Comma-separated list of violated categories],
  "explanation": [Optional. Only include if there is a violation.]
}}
Do not include markdown formatting or code fences in your response."""
```